**My MCP App works in Claude on my laptop and in the browser, but on my iPhone the images and scripts never load. Where do I even start looking?**

Look first at whatever sits in front of those files: your server, your CDN, or your web application firewall (WAF). Check whether any of them decides who gets access by reading the `Referer` header. When an MCP App in Claude runs correctly on desktop and web but cannot fetch scripts, images, or API data on iOS, a `Referer` check is the thing to rule out. WebKit on iOS leaves that header off cross-origin subresource requests, so a rule that insists on it turns away iOS traffic while letting the other platforms through.